**Pointing a session at the right issue tracker account**

To have a Claude Managed Agents session work in `acme-prod` and not `acme-sandbox`, when both issue tracker accounts share an MCP server URL, attach the production vault alone. Only one credential per server URL is used by a session. The arrangement depends on earlier setup: one vault per account, each holding a `wag` credential whose `aud_tenant` field carries that account's identifier. `wag` is the credential type of workload authorization grants, currently in beta.